**Q: If Juno is designed to be non-judgmental, doesn't it risk just agreeing with everything users say?**

That risk is real, and Anthropic's case study on Juno, a health assistant for people with chronic illness, acknowledges it. Juno keeps a non-judgmental tone on purpose, because people then tell it things they might hold back from a live conversation, surfacing patterns a clinical intake might miss. The same closeness has a downside: a model that agrees with whatever a user says can be highly retentive and quietly harmful. CEO Marshall Gould described the goal this way: "Our aim isn't to be the nicest chatbot in the world. It's to create something more actionable, to make people healthier."